`planning_text` stores the plan that Claude wrote before producing a test case in the Claude Cookbook recipe "Generate synthetic test data for your prompt template" (Python). The recipe fills it by searching Claude's response, `result`, for the content between `<planning>` tags, stripping it, and wrapping it in those tags again. The assignment runs only when `planning_text` has no value yet, which leaves an existing or edited plan untouched.

```python
planning_match = re.search(r"<planning>(.*?)</planning>", result, re.DOTALL)
if planning_match and not planning_text:
    planning_text = "<planning>\n" + planning_match.group(1).strip() + "\n</planning>"
```